**Scenario: joining and leaving a Claude Team organization**

Priya has used a personal Claude account for a while, and her employer now adds her to its Team plan. The same rules would apply on an Enterprise plan.

**On joining.** Priya signed up for her personal account with the same email address she uses for the organization. That match is the condition for bringing much of her work directly into the organization's workspace, with no export involved. She knows that not everything moves. A colleague whose personal account uses a different address from his organization account can't use this option.

**Some time later.** Priya is about to leave the organization and wants a copy of her chats. An Owner has already turned on "Allow members to export their own data", so the "Export data" button appears under Settings > Privacy in the web app, and she clicks it.

Nothing downloads immediately. After a small delay while the export is generated, a download link arrives at the email address associated with her account, and she has to be signed in to that account to use it.

**What she receives.** A member's export on Team or Enterprise holds the member's own chats and links to artifacts they own. The contents of files she uploaded are not in it. The artifact links carry a catch for someone in her position: after leaving the organization, she may not be able to open them. While she still has access, she opens the artifacts she wants and exports or downloads each one where that option is available.